**Q: I like kicking off my Claude eval overnight, and it isn't cheap. Last time I woke up to a run full of errors. Is there a quick sanity check I can do beforehand?**

Run a canary: a single case sent ahead of the full pass. Before any unattended or expensive pass in a hill-climbing loop (changing a Claude-powered app and rescoring it on a fixed eval each round), run one case and compare its error and latency profile with the baseline's. The baseline is your starting-point run.

If the canary looks degraded, hold the pass rather than burn the round. A pre-pass gate like this costs at most one case, while the full pass costs all of them.